A two-person team building a recipe-planning assistant has been creating its Claude Managed Agents resources by hand and now wants their definitions kept in the repository. One of them has heard that Anthropic publishes a Terraform provider and proposes learning Terraform just for this job. Nothing else in the project uses Terraform.

For a project in that position, the recommended tool is `ant apply`, a command of the Anthropic CLI (`ant`) for managing Managed Agents resources. The deciding question is whether Terraform is already part of the project. When it isn't, `ant apply` is recommended over the Anthropic Terraform provider, `anthropics/anthropic`, which is in beta and is expected to have breaking changes. The recipe team therefore skips Terraform and manages its agents with `ant apply`.